A `PostToolUse` hook in Claude Code, such as a plugin hook that runs a script after every `Write` or `Edit`, shows nothing in the transcript when it exits 0. To test one, load the plugin and ask Claude to edit a file. Then confirm that the hook ran in one of two ways: check debug logging, or look at what the script itself changed.